Claude Desktop keeps crashing on a designer's laptop, and the help desk technician expects Anthropic to have the crash reports, since nobody blocked them. Last month, though, his team reduced the settings saved on devices.

That change explains the gap. With **Keep only your organization ID and restrictions on disk** turned on in the Enterprise Admin Console, Claude Desktop 2.7032.0 and later trims its on-device configuration copy. From the first launch after a device trims the copy, the app sends no crash reports to Anthropic, even while **Block essential telemetry** is off. An app that is already running keeps sending crash reports until it relaunches. Error stack traces and performance timings still leave the device while **Block essential telemetry** is off. For support, the technician must collect logs from the affected laptop himself.